**Fable and Mythos are Claude API exclusives for adaptive thinking, right? That's what I've been telling my team.**

That's not correct. Microsoft Foundry (hosted on Anthropic) and Claude Models on Google Cloud (Google managed) both offer adaptive thinking on these families through the Messages API. Adaptive thinking lets Claude determine for each request whether to think and for how long.

Each of the two platforms lists three Fable models, which are Claude Fable 5.2, Claude Fable 5.1, and Claude Fable 5. Each also lists three Mythos models: Claude Mythos 5.2, Claude Mythos 5.1, and Claude Mythos 5. Claude Mythos Preview isn't among them on either platform, and Microsoft Foundry (hosted on Azure) lists no Fable or Mythos model for the feature.